**Q: OK, I've got my PDF loaded in Python and I want Claude on Amazon Bedrock to summarize it. How do I send the file and my instruction together?**

Put both in one user message, whose content is a list with two blocks. The document block carries the PDF, and the text block carries your instruction:

```python
with open("./earth.pdf", "rb") as f:
    file_bytes = f.read()

content = [
    {"document": {"format": "pdf", "name": "earth", "source": {"bytes": file_bytes}}},
    {"text": "Summarize this document in one sentence"},
]
```

Use this list as the content of the user message you send to Claude on Amazon Bedrock. The `"document"` object needs its three required fields, `"format"`, `"name"`, and `"source"`. To ask something else about the file, such as a specific question about its content, change the string in the `"text"` block.